The Users page in the Claude for Government organization admin portal is where an owner finds users, changes their role or seat tier, and checks their usage. The Seats page gives the counts: how many seats of each tier the organization has and how many are currently in use. A role decides what a member can manage, and a seat tier decides which models they can use and how much.